The add-key error on claude.ai reports that the check on a customer-managed encryption key (CMEK) failed:

```text
The encryption key couldn't be added.
```

The cause is among the verification failures for the key's service: AWS KMS, Google Cloud KMS, or Azure Key Vault. To retry, click **Add key** again, and the dialog box opens with the earlier details. Select the checkbox, click **Continue**, then click **Add**.